The thin payload of a Managed Agents webhook is intentional: the body carries the event type and resource IDs only. It does not include `stop_reason`, `outcome_evaluations` or credential secrets, so a handler fetches the resource for current state. With the Python SDK, where `data` is the verified event's `event.data`:

```python
session = client.beta.sessions.retrieve(data.session_id)
```

`stop_reason` is a special case. The session object has no such field, so list the session's events to find it.